Zero data retention, for privacy, and safeguards that detect misuse are brought together in one approach that Anthropic wrote about on September 1, 2026. Anthropic characterizes the misuse-detection safeguards as state-of-the-art and says the approach was being developed with its customers. Its name is Enterprise Frontier Safeguards, abbreviated EFS.